`/commercial-legal:review`, a skill in Anthropic's Commercial Counsel plugin, tells Claude to follow each selected review skill's workflow fully. When several apply, they run in sequence and their output is integrated into one memo, not separate memos. The skill then checks for escalations: any issue that exceeds the reviewer's authority under the matrix in the plugin's CLAUDE.md triggers escalation-flagger, which routes the issue and drafts the ask.